A repository on **Manual (@claude steward)** can still see Claude's PR Steward start on a pull request that nobody commented on or labeled. The explanation is a choice by the pull request's author: PR Steward also starts on the pull requests of any developer who has selected **Act on its own**. An administrator who uses the Manual setting to pilot PR Steward should expect these starts alongside the ones that people request.